**Moving a session request from the SDK to the terminal**

Reproducing an SDK session call at the command line takes one more beta than the SDK code may show, since the SDK supplies the Managed Agents beta on session calls by itself. Against a self-hosted Claude Managed Agents server with the preview Files API, cURL users put `self-hosted-files-2026-12-09` in the `anthropic-beta` header. Users of the `ant` CLI pass that files beta with `--beta`, and on session commands they add a second option, `--beta managed-agents-2026-04-01`.